**How to order Claude through California's SITeS program**

California public bodies can buy Anthropic's Claude through Statewide IT Shared Services (SITeS), a program of the California Department of Technology (CDT). The program is open to state entities and to local governments, including cities and counties. Purchases fall under agreement STP-GENAI-26-ANTHROPIC and receive the applicable discounts. CDT administers the contract, and eligibility determinations belong to CDT as well.

An order takes three steps.

**Step 1: Size the order with Anthropic.** Submit a Contact Sales form to begin. Anthropic's public sector team then works with you to right-size the order and answers any product questions.

**Step 2: Complete Std. Form 20A.** This form is the Statewide Telecommunications/IT Order Request, and its electronic version is at cadtprod.service-now.com/ostp. Turn to Exhibit B of the contract, on pages 25–26, and enter only the SKUs (the contract's orderable items) that you need.

**Step 3: Submit Form 20A to CDT.** The way to submit depends on what kind of buyer you are:

- A state entity submits the form through the OSTP Intake portal.
- A local agency emails the completed form to CDTStatewides@state.ca.gov.

Two organizations are involved along the way. Anthropic handles the first step, covering order size and questions about the product, while the finished Form 20A goes to CDT. A county, for example, would start with Anthropic's Contact Sales form, fill in Form 20A with its Exhibit B SKUs, and send it to CDT by email because it is a local agency.